**Q: I built a skill with the Small Business plugin that emails customers, and I'd like two teammates to use it. Anything to watch for?**

Anthropic's build-agent skill addresses this in its gotchas file, which calls such a skill "a genuine hazard" when it is run by someone who didn't build it and doesn't know its assumptions. The owner sharing it usually isn't thinking about that, so a bare "Shared with your team." is the bad example.

In the good example, Claude tells the owner, who is sharing with Teri and Marcus, that the skill sends email from whoever runs it and assumes the USD 50 skip rule the owner set. Claude recommends making it draft-only for them, so they review and send rather than messages going out automatically. The decision stays with the owner: "Your call."